**`--generate-audio` stays on with a voice reference**

`--generate-audio` is the QuickDesign CLI option, on by default, under which Seedance 2.0 R2V (reference-to-video) produces a segment's native audio. Supplying reference audio through `audio_urls` or `--reference-audio` does not replace it. The QuickDesign skill describes the reference as a character anchor only: each segment still generates its own dialogue audio, so the option must remain on.